**Checking OAuth `state` in a mobile app with no server session**

A mobile app without a server-side session still needs a place to keep the OAuth `state` value between the redirect and the callback, so that it can detect Cross-Site Request Forgery. Secure storage fills that role through three calls:

```javascript
await SecureStore.setItemAsync('oauth_state', state);
const storedState = await SecureStore.getItemAsync('oauth_state');
await SecureStore.deleteItemAsync('oauth_state');
```

The first saves the value, the second retrieves it in the callback, and the third cleans up. Between reading and deleting, a mismatch with the received state throws a "CSRF detected" error. The Zoom plugin's OAuth guide, in Anthropic's knowledge-work-plugins GitHub repository, shows this `SecureStore` pattern.